Sana leaves a long refactoring session running on her office workstation and wants to keep steering it from her phone on the train. She asks her administrator whether that is allowed and whether a new phone needs an extra step.

The feature is Remote Control for Claude Code, and the administrator can read its state from the Compliance API with `GET /v1/compliance/organizations/{organization_id}/settings`. The boolean `claude_code_remote_control_enabled` ("Remote Control") reports whether members can use claude.ai or the Claude mobile app to continue Claude Code sessions that run on their computer. The boolean `claude_code_trusted_devices_required` ("Require trusted devices") reports whether members must verify each new device before it can connect remotely to Claude on their computer. If both are true, Sana verifies her new phone first and then continues the session. Limits from her role are not reflected in these values.